**Questions and answers: hooks, settings hooks and mods in Claude Code**

*I already use hooks in Claude Code. Are those mods?*
Not if they live in a settings file. Claude Code applies the word "hooks" to two things. A settings hook is a shell command, HTTP request, or prompt that you configure in a settings file to run on an event. A mod's hook is a handler function that runs inside Claude Code.

*What is a mod, then?*
It is a plugin, built from JavaScript or TypeScript event handlers, that changes Claude Code's appearance and behavior. Events include a tool call, a submitted prompt, and a part of the interface being drawn. On each one, the handler can watch, change, or take over.

*Why does running inside Claude Code matter?*
Settings hooks, skills, status lines, and MCP servers all operate from the outside, by running a script or giving Claude text or tools. Running inside lets a mod do things they can't.

*What is an example?*
Sharing data between hooks. A mod's hooks all see the variables in the mod's file, which lets one hook show what another recorded. One hook might tally tool calls while a second prints the tally beside the spinner.

*Should I rewrite my settings hooks as mods?*
Compare first. If a settings hook, a skill, or an MCP server already does what you need, weigh it against a mod before writing one.